A moving company tracks its crews' hours in an app that is neither Gusto nor QuickBooks Payroll, and the owner asks whether payroll prep can draw from it. The payroll-prep skill in Anthropic's small-business plugin describes its named connectors as "the tested paths, not a wall." When an owner wants the flow to use a tool that isn't connected or listed, the skill tells Claude to offer `build-connector`. It checks the connector directory first and otherwise connects through Zapier; it never hand-builds against a raw API. Once the connection exists, the mover's app joins payroll-prep like any other optional connector. The approval gates stay the same, so nothing is staged until the owner explicitly approves the run, and the owner is still the one who submits payroll.